**I've been using computer use in Claude Desktop for a while now. I assume everyone, including me, has to go into settings and switch Background mode on by hand?**

Not everyone. When Anthropic launched Background mode for computer use on September 2, 2026, people who already used computer use on macOS 15 or later were moved to Background mode, so if that describes you, the switch has been made for you. Everyone else turns it on in the Claude Desktop app under Settings > General > Computer use. The mode is a beta on Pro and Max plans, and it lets Claude use Mac apps while you work in another window.